**Arguments for /litigation-legal:matter-workspace?**

The command, part of the litigation-legal plugin in anthropics/claude-for-legal, declares this argument hint:

```
<new | list | switch | close | none> [slug]
```

First comes a subcommand, one of five words, followed where needed by a slug, the short lowercase-with-hyphens name of a matter. The skill tells Claude to look at the first token of `$ARGUMENTS` and dispatch on it. So in `/litigation-legal:matter-workspace switch zenith-renewal`, the token `switch` picks the action and `zenith-renewal` names the matter. The `new`, `switch` and `close` subcommands are shown with a slug, while `list` and `none` are shown without one.